**Who reviews Safety Cases**

Your own team reviews Safety Cases for a Claude Platform workspace in which Anthropic Human Review is turned off, so people need to be assigned to that work. One feature makes this the standing arrangement: Enterprise Frontier Safeguards, which is in beta. Under it, Anthropic Human Review is off at all times, and case review falls to the customer. Plan for this responsibility before selecting or attaching a customer-owned Google Cloud Storage bucket to a workspace.